**Q: A teammate says that moving our agent's sandbox onto our own servers changes how long session history is kept. Is that so?**

It isn't. Claude Managed Agents (beta) lets tools run in either a cloud environment or a self-hosted sandbox, and neither option alters how long Managed Agents keeps session history. The compliance coverage of Managed Agents also stays the same under both options.

What the choice does decide is who secures the sandbox: Anthropic for a cloud environment, you for a self-hosted one. Retention is handled separately. Sessions are stateful resources whose transcripts persist until you delete them, so store the events you want to keep in your own logs and delete sessions you no longer need.